Priya runs a customer-support agent built on the Claude Agent SDK. When a ticket goes wrong overnight, she has only scattered `print` output. She cannot tell which tools the agent called or whether a slow reply came from the model.

The Agent SDK's OpenTelemetry export fits this gap. It sends traces, metrics, and log events to any backend that accepts the OpenTelemetry Protocol (OTLP). That backend can be a hosted observability platform or a collector her team hosts itself. From that data she can see which tools were called, how long each model request took, how many tokens were spent, and where failures occurred.

To start, she sets `CLAUDE_CODE_ENABLE_TELEMETRY=1`, chooses at least one exporter (for example `OTEL_LOGS_EXPORTER=otlp`), and points `OTEL_EXPORTER_OTLP_ENDPOINT` at her collector. Traces are in beta and also need `CLAUDE_CODE_ENHANCED_TELEMETRY_BETA=1`.